**Where do I download the Claude Science installer for Linux? Our lab is on a Team plan.**

There's nothing to install anymore. The installer you're thinking of belonged to the old Claude Science desktop app, which you installed on macOS, Windows, or Linux, and that app has closed. The current Claude Science is part of Claude, and you turn it on at claude.ai/science.

Because your lab is on a Team plan, one step comes before that. On Team and Enterprise plans, an Owner must first turn Claude Science on in **Organization settings > Claude Science**, found at claude.ai/admin-settings/claude-science. After the Owner has done so, you can go to claude.ai/science and turn it on yourself.